A data engineer's ranking script converts Claude's whole reply straight to a float, so any reply that isn't a bare number stops the job halfway through her document set.

The ranking code in the Claude Cookbook guide "Summarization with Claude" is more tolerant. After asking `claude-haiku-5-5` to rate a document summary from 0 to 10, the Python code searches the reply for a number and uses 0.0 when it finds none:

```python
match = re.search(r"\d+(?:\.\d+)?", get_text(response))
ranked_score = float(match.group()) if match else 0.0
ranked_scores.append(ranked_score)
```

The pattern accepts whole numbers and decimals, and `get_text` is the guide's helper for the reply's text. Once every summary has a score, NumPy sorts them from highest to lowest and keeps the first `top_k`:

```python
ranked_indices = np.argsort(ranked_scores)[::-1][:top_k]
return [(self.documents[i]["id"], ranked_scores[i]) for i in ranked_indices]
```

The result is a list of (document id, score) pairs.